Lawyers looking for Claude use cases in compliance and regulatory work, in litigation and disputes, in transactional practice, or in an in-house department will find those four categories used as the organizing scheme of one Anthropic document. That document is Anthropic's deployment guide for the legal industry, which was announced in a May 15, 2026 article on how legal professionals use Claude.